Progress, Plans and Problems are the three things that one type of team update covers in Anthropic's skill for writing a company's internal communications. That skill, internal-comms, is a folder of instructions for Claude in the anthropics/skills repository on GitHub, and it handles this format alongside company newsletters, FAQ responses, status reports and others. The term also appears among the skill's keywords. Taking the three initial letters together, internal-comms calls an update of this kind a "3P update."